**`[Authorize]` on tools in the MCP C# SDK**

The `[Authorize]` attribute provides per-tool authorization in a Model Context Protocol (MCP) server built with the C# SDK. It has a limit: when the check on a tool fails, the server returns a JSON-RPC error and sends no `403` challenge. Clients therefore can't begin step-up authorization, in which they request the missing scope, from that failure.